Anthropic's client-side compaction instruction for Claude Fable 5.1, used when an application summarizes a long conversation itself, aims for a summary from which a new context window can continue without redoing work. It requires six items: problems, options considered, decisions and constraints, current status, open items, and hard-to-reconstruct details. About these it says, "Be complete on these even at the cost of length; keep everything else concise." The user's statements stay close to their own words, while the model's explanations and reasoning shrink to what they concluded or produced.